**Q: Is a regex fine for grabbing values out of Claude Sonnet 5.6's tool call arguments, or should I do something sturdier?**

Use a standard JSON parser. Claude Sonnet 5.6 can escape tool call arguments differently from Claude Sonnet 4.5, Claude Sonnet 4 and Claude Haiku 4.5, so a pattern written around one of those models' escaping isn't safe to carry over.

If your code comes from Claude Sonnet 4, there's a second difference: string values keep their trailing newlines on Claude Sonnet 5.6. An argument can end in a newline even after correct parsing. Review any code that needs an exact match, such as a comparison between an argument and a stored string.